`map[string]any`, `Dictionary<string, JsonElement>` and `JsonOutputFormat.Schema` are the containers for a raw JSON schema in the Claude Go, C# and Java SDKs respectively. The Java one is populated through `putAdditionalProperty()` calls, while the TypeScript SDK takes an ordinary object literal. Each container feeds structured outputs, which make Claude's response match the schema. Anthropic's contact-extraction example fills every one of them with `type`, `properties`, `required` and `additionalProperties`, the last set to `false`.

```go
Schema: map[string]any{
	"type":                 "object",
	"properties":           map[string]any{"email": map[string]string{"type": "string"}},
	"required":             []string{"email"},
	"additionalProperties": false,
},
```